The `model-check` command in the anthropics/claude-cookbooks repository sorts older Claude models into two categories and requires Claude to say which one it found. A *superseded* model is still served, but a newer model exists in the same family. A *retired or deprecated* model is one that the model-deprecations page lists as Retired or Deprecated. The distinction applies when Claude reviews a pull request's changed files.